**A correct scope list that still gets turned away**

Imagine that the **Permissions** tab of a Linked billing (beta) app shows every scope that the back end asks for, but `auth.claude.com` rejects the pushed authorization request. If the scopes were edited only moments ago, the update may still be on its way, and resending after a few minutes' wait is the remedy. If the app truly lacks a requested scope, the request is refused for that reason instead. Both situations return the same error, `invalid_scope`.